**Q: If Claude reads my inbox or checks a coworker's calendar in Outlook, does that end up in our company's OpenTelemetry collector?**

It can, as tool output. In Claude for Outlook, tool outputs sent to a custom collector can include emails, attachments, and calendar entries that Claude reads with a tool, with the names and email addresses of senders, recipients, and attendees. When Claude looks for a meeting time, outputs can include other people's free and busy times. If a person's calendar sharing lets you see their meeting titles, the collector can receive those titles too. A collector delivered by an administrator-managed settings document gets tool outputs only if the administrator selected that content category and turned traces on.